Before pushing his own change, Tomás wants to know whether the automated helper on his GitHub pull request is busy right now or merely standing by. His habit has been to scroll through the whole comment history and guess.

The labels answer this faster. PR Steward, the agent that works on pull requests you open in repositories where it's on, uses two of them:

- `claude-pr-steward-watching` is there while it watches the pull request.
- `claude-pr-steward-is-working` is there while it works, for example on a fix for a failed test.

When a piece of work ends, PR Steward removes `claude-pr-steward-is-working` and continues to watch the pull request. If Tomás sees only the watching label, PR Steward is idle but still active. To stop it there, he removes the watching label.